**Finding a store after the demo is dismantled**

An agency built a trade-show demo for a coffee roaster, with an agent that saved tasting notes. Midway through, a colleague archived the memory store holding them, outside Terraform. When the show ended, `terraform destroy` finished without errors, and the developer ticked off the cleanup.

The cleanup is incomplete. Once someone archives a memory store, the Anthropic Terraform provider stops managing that `anthropic_beta_memory_store`. A destroy then succeeds while leaving behind the store and any documents still inside it. Running `terraform destroy` again will not help.

Removal has to go through the Claude Platform API, in two steps:

1. List the memory stores with `include_archived`, and note the ID of the archived store.
2. Delete the store through the API using that ID.

These steps remove both the store and the tasting notes left in it.